Reviewing a Claude Cowork deliverable works like reading a draft from someone you trust but don't yet fully know, with your discernment turned on. Three checks matter, especially the first few times. Does it meet the actual objective, or did Claude produce something subtly different from what was asked? Are the facts accurate? Does anything sound made up?